The fastest way to feel what a use case registry provides, according to the cold-start-interview skill of the ai-governance-legal plugin (anthropics/claude-for-legal), is to triage one real use case from the backlog, and the skill recommends that as a first task. Suppose a PM wants to add an AI feature: the proposal is checked against the team's registry of AI use cases and sorted as approved, conditional or not approved. The command that does the sorting is:

```
/ai-governance-legal:use-case-triage
```